Self-hosted worker authentication for Managed Agents uses AWS credentials on Claude Platform on AWS. A worker authenticates with IAM/SigV4 or an AWS-Console API key plus the `AnthropicSelfHostedEnvironmentAccess` managed policy. Console-generated environment keys don't work against the AWS endpoint, which follows the pattern `https://aws-external-anthropic.{region}.api.aws/v1/...`. This is one of three Managed Agents differences from the first-party Claude API; the other two concern autonomous session length and memory stores on self-hosted environments.